How many permission grants does one key need? Hana's esports coaching product serves Claude to teams through Google Cloud's EU multi-region and Global endpoints, and she counted two.

The count is four. Under Enterprise Frontier Safeguards (EFS), a beta that Google Cloud calls Preview, a single Cloud KMS key can serve several regions, where a region is a group of endpoints (`us`, `eu` or `global`). Each region that the key serves needs its own pair of grants to the EFS key service, with `ar-us`, `ar-eu` or `ar-global` in the service account address. For `eu`:

```bash
gcloud kms keys add-iam-policy-binding KEY \
  --project=KEY_PROJECT_ID --keyring=KEY_RING --location=LOCATION \
  --member=serviceAccount:cmek-service@pinnacle-antfort-ar-eu.iam.gserviceaccount.com \
  --role=roles/cloudkms.cryptoKeyEncrypterDecrypter

gcloud kms keys add-iam-policy-binding KEY \
  --project=KEY_PROJECT_ID --keyring=KEY_RING --location=LOCATION \
  --member=serviceAccount:cmek-service@pinnacle-antfort-ar-eu.iam.gserviceaccount.com \
  --role=roles/cloudkms.viewer
```

Hana repeats both commands with `ar-global` in place of `ar-eu`. Adding the `us` region would take another pair, for `cmek-service@pinnacle-antfort-ar-us.iam.gserviceaccount.com`.